**We've run tool-result clearing alone for a while and are adding compaction. Should the clearing settings stay as they are?**

Revisit them. The Claude Cookbook's context engineering example (published March 20, 2026) used a 30K trigger and `keep=4` when the `clear_tool_uses_20250919` edit ran by itself. In its run combining clearing, compaction and the memory tool, it switched to a higher clearing trigger and `keep=6` so that clearing and compaction split the work.

The two Claude API features do different jobs. Clearing (beta `context-management-2025-06-27`) replaces old tool results with placeholders at no inference cost. Compaction summarizes dialogue and tool results together, losing verbatim detail. Those cookbook values were chosen for one research agent, so test a few configurations against your own workload before settling.